# A Node worker that must not leave browsers behind

A used-bike marketplace runs a Node worker in which Claude checks listings on other sites. When a run throws, the browser stays open, and the developer's own request loop keeps growing.

The Anthropic TypeScript SDK's tool runner takes over the agentic loop, and a `finally` block guarantees `await browser.close()`. The browser toolset for Claude's browser use tool is in beta. Here `MyBrowser` is the driver, a subclass of `BetaAbstractBrowserToolset20260801`; `backend` is the browser wrapper; and `urlPolicy` is the function that blocks unwanted URLs. With `runToolsEagerly: true`, a call can begin before the response has finished.

```typescript
const client = new Anthropic();
const browser = new MyBrowser(backend, { urlPolicy });
try {
  const runner = client.beta.messages.toolRunner({
    model: "claude-opus-5-6",
    max_tokens: 1024,
    tools: [browser],
    messages: [{ role: "user", content: "Open example.com and tell me the page heading." }],
    stream: true,
    runToolsEagerly: true
  });
  for await (const stream of runner) {
    console.log(await stream.finalMessage());
  }
} finally {
  await browser.close();
}
```